A freelance developer has been hired by a property management firm to make its maintenance system send updates into the staff's Zoom chat. Before writing any code, she has to settle how her app will sign in to Zoom.

The team-chat skill in the partner-built Zoom plugin, part of Anthropic's knowledge-work-plugins GitHub repository, explains that Zoom Team Chat integrations commonly use one of two auth models. The first is User OAuth (authorization code), which goes with the user-level Team Chat API. The second is client credentials, which goes with the bot-level Chatbot API.

The choice follows from who should appear as the sender. If the maintenance updates should look as if a staff member posted them, she uses User OAuth. If they should come from a bot, she uses client credentials.